A response from Claude Sonnet 5.6 can end before it reaches the tool call if the request sets no effort level and leaves too little room for thinking. This Python request allows for both while nudging the model toward a weather tool, which it may still decline to call:

```python
client.messages.create(
    model="claude-sonnet-5-6",
    max_tokens=16000,
    output_config={"effort": "medium"},
    tools=[{**tool, "strict": True} for tool in tools],
    tool_choice={"type": "auto"},
    messages=[
        {
            "role": "user",
            "content": "What's the weather in Paris? Use the get_weather tool.",
        }
    ],
)
```

The steering comes from naming `get_weather` in the message, strict tools and `tool_choice={"type": "auto"}`.